**Organization export before leaving Claude Enterprise**

An organization export gives a Claude Enterprise organization a file for its records, and only the Primary Owner can run one. It is part of preparing for a move to Claude Desktop on 3P, the desktop app running on a third-party cloud provider. The download link expires after 24 hours and may work only once, so the Primary Owner should download the file right away.